A bicycle manufacturer's dealer portal needs 6,000 product Q&A entries, and every request to Claude carries the same thick specification booklet. The developer turned on prompt caching for the booklet, which lets requests reuse shared content, but the bulk job gets fewer cache hits than expected.

Timing is a likely factor. The Message Batches API processes requests asynchronously, and a batch can take longer than 5 minutes. Most finish within 1 hour, and processing may run up to 24 hours before a batch expires.

For batches whose requests share context, the 1-hour cache duration is worth considering, since it can give better cache hit rates. The developer switches the cached booklet to the 1-hour duration and resubmits. Warming the cache inside the batch with `max_tokens: 0` is not an option, because that value returns a validation error.